**Shorter waits for conversation summaries**

Fatima refactors a large codebase in Claude Code sessions that last for hours. She had been putting off summarizing the conversation because the pause broke her concentration.

Compaction, the step in which Claude Code writes a summary of the conversation, became faster in version 2.1.341 (December 9, 2026). The summary is now written directly, without a draft first. The improvement applied in three places:

- `/compact`
- auto-compact
- `/rewind`

Fatima runs `claude --version` to confirm that she has 2.1.341 or later, then uses `/compact` as before. The speedup also reaches the summaries written by auto-compact and by `/rewind`.